Some outcomes of an application from a vendor's link leave a company with no way forward to Enterprise Frontier Safeguards (EFS), a beta program, on its own. The EFS terms may be closed to it (**You're approved** alongside **Set up organizations**). Its organization may be unable to accept them (**Setup isn't open for this organization yet**). Or the result may be **Not eligible yet** with nothing about when reapplying is possible. For all three, the button to use in Anthropic's Verification Portal is **Contact support**.